Following a dependency bump, a pet-insurance quote explainer shows two odd symptoms: recorded test replies no longer stand in for Claude, and Claude requests have vanished from its traces. No error explains either one. Both have the same cause. Version 1.x of the `anthropic` Python SDK moved its HTTP layer from `httpx` to the fork `httpx2`, so anything that patches `httpx` silently stops seeing SDK traffic.

Two families of tools are affected:

- HTTP mocking: `respx`, `pytest_httpx` / `httpx_mock`, `vcr` and `MockTransport`
- Tracing and APM (application performance monitoring) instrumentation: OpenTelemetry's `HTTPXClientInstrumentor` from `opentelemetry.instrumentation.httpx`, and Sentry's `HttpxIntegration`

Because the failure is quiet, a 0.x to 1.x upgrade searches for these names up front:

```bash
rg -n -F "respx" tests/
rg -n -F "HTTPXClientInstrumentor" src/
```

Tests that get edited must stay meaningful.